**Saving a Skill-generated document under its own name**

*I'm pretty new to the Claude API. I have a `file_id` from a PowerPoint that an Agent Skill created, and I'd like it on my laptop with a proper filename. How do I do that in Python?*

Two Files API calls and one write will do it with the Anthropic Python SDK. First fetch the metadata, which includes the filename. Then download the content and write it to disk under that name:

```python
client = anthropic.Anthropic()

file_metadata = client.files.retrieve_metadata(file_id=file_id)
file_content = client.files.download(file_id=file_id)
file_content.write_to_file(file_metadata.filename)
```

Here `file_id` is the identifier that the Messages API response returned for the file. If the Skill produced several documents, each has its own `file_id`, so run these three lines once per ID.